The Primary Owner of a publishing house's Claude Enterprise organization is its founder, whose account was never added to the company's Identity Provider (IdP) directory. Mei, the IT manager, is about to let the directory control membership and worries that the founder will be dropped.

The feature she is enabling is SCIM directory sync, available on Enterprise plans but not Team plans, which adds and removes members to match the IdP. The Primary Owner is exempt from this reconciliation. If that account is absent from the IdP directory, or belongs to no group mapped to a role, the sync skips it, and its membership and role are preserved. Only the single Primary Owner role is protected; Owners and Admins get no exemption. The founder must also still authenticate through single sign-on if their email is on a domain where SSO is enforced.